Halfway through a chat with Claude about a fundraising dinner, a nonprofit coordinator realizes he needs an invitation. He wonders whether he has to leave the conversation and open a separate tool to make one. He does not. Claude Design, Anthropic's product in which Claude builds a first version of a visual from a description, can be used in any conversation with Claude. That includes Claude Code and the Artifacts tab. He can describe the invitation in the chat he already has open.

All of Claude Design's features come along in those places, including on-canvas editing, so he can also adjust the result there. One place is still pending: Anthropic lists Claude Design in Claude Tag as coming soon.